Field technicians at a solar installer say the site-survey plugin does nothing for them. An upload timed out last week, and the developer searches the version's data for a flag showing that setup finished.

No field in Claude Platform's Plugins API shows whether a stored upload completed registering its skills with claude.ai, and failures other than `registration_pending` can also leave that step incomplete. First rule out the version's content scan and the plugin's installation settings. Then the pin decides:

- **Not pinned:** follow the `registration_pending` steps and upload the same files again. This stores an identical version, normally served at once, and members can lose the plugin through content scanning.
- **Pinned** (`served_version_id` was set): upload the files as a new version, then set `served_version_id` to it. While pinned, neither an upload nor setting the version already served registers anything.